**Q: Our admin controls plugins and hasn't turned on the Finance plugin in Claude Cowork. I assume that means I can't make variance slides until they do?**

That assumption is wrong, and you can go ahead now. The Finance plugin is optional for building exec slides from a variance workbook in Claude Cowork. If your admin manages plugins and it isn't available yet, skip it, because the slide-building prompt works without it. What the plugin adds is a starting point. It ships with the `/financial-statements` skill and seven other close-week skills, and it already knows how to read a variance table and frame it for an executive audience.